**Q: I started a Claude Managed Agents session on Amazon Bedrock and then realized I forgot to attach an S3 folder. Can I add it to the running session?**

No. On Amazon Bedrock (beta), the `resources` of a session's sandbox cannot be changed after the session is created. That applies to the whole list, whichever types it contains: `memory_store`, `s3_mount`, `s3_object` and `sandbox_path`.

To use the folder as a session resource, create a new session with `POST /anthropic/v1/sessions` and include the complete `resources` array in that request. Plan the list with its limits in mind: a session takes a maximum of 8 `memory_store` entries and 20 entries of the other types together.